Vapi is a North American software startup, profiled in a Claude customer case study, that offers an enterprise platform for building, deploying and managing AI voice agents. These agents handle real customer calls without a human on the line. The platform is API-native and deeply configurable, with more than a dozen configuration points that run from audio ingestion and endpointing to tool-call structure and fallback logic.